A product lead at a travel company assumes her support agent should run on the largest model with every reasoning option switched on, and her engineer wants evidence before paying for that. The eval-audit-and-sweep skill for Claude Code addresses this question. It belongs to the "Picking the Right Model" workshop at the Code with Claude conference and lives in the `rightmodel` folder of anthropics/cwc-workshops. Its Phase 2 reference, `references/sweep.md`, asks which cell, meaning one combination of model and parameters, gives the best quality per dollar and per second for a given task. The guide argues that the answer is almost never "the biggest model with everything turned on," and that the only way to know is to measure. It is framework-agnostic, and harness details go in companion files such as `tau2-bench.md` for Sierra's tau2-bench. The workshop materials are marked as not maintained.